**`anthropic.openTelemetry` and its two sibling properties**

`anthropic.openTelemetry` is one of three system properties that the Anthropic Java SDK uses for OpenTelemetry tracing of Claude API calls. The others are `anthropic.openTelemetryTracesContentMode` and `anthropic.openTelemetryTracesMaxContentBytes`. All three take precedence over the environment, so a property wins when an environment variable gives a different value. Environment variables themselves are read only by a client built with `fromEnv()`, such as `AnthropicOkHttpClient.fromEnv()`.